**`oauth_client_secret_id` and `oauth_app_id` on client secret activities**

`oauth_client_secret_id` is a field on two Claude Compliance API activities returned by `GET /v1/compliance/activities`: `platform_oauth_app_client_secret_created` and `platform_oauth_app_client_secret_revoked`. Its value is a tagged ID that identifies the client secret; it is not the secret. Both activities also include `oauth_app_id`, the tagged ID of the OAuth app that the secret belongs to, or belonged to in the case of a revoked secret.